**Q: Setting up Claude Code's apt packages on Linux, and the signing key download ends in `curl: (23)`. Is the key server down?**

That code points at your side. For a command that saves a download, `curl: (23) client returned ERROR on write` or `curl: (23) Failure writing output to destination` means curl couldn't write the file.

Copy the key download command again from the install steps for the Claude Code packages, or for the desktop app if that's what you're installing, and make sure its `sudo` comes along. Next, look at the key path in that command. If the folder it points to doesn't exist, create it by running `sudo install -d -m 0755` followed by the folder's path, and then repeat the download.